**We use the Claude Platform already. Can any organization link its billing in Omni Analytics so that Anthropic charges for the Claude usage?**

Not every organization can. Omni Analytics supports linked billing, which is in beta, and it comes with a condition: Anthropic must bill your Claude Platform organization directly. If it does, you can link that organization in Omni Analytics. Once the link is made, Anthropic bills you for the Claude usage that takes place in Omni Analytics. Check first who bills your Claude Platform organization, since the option is offered to customers whom Anthropic bills directly. Any subscription that Omni Analytics charges stays outside this arrangement and is billed separately.